**A promise that never resolves**

Noor's chatbot backend, written with the TypeScript Agent SDK, waits for a result whose `user_message_uuids` list includes each sent message's `uuid`. After her team added a `UserPromptSubmit` hook that blocks certain prompts, some requests hang indefinitely.

The hanging requests were sent while another turn was running. Normally Claude Code picks up such a message and adds its `uuid` to the result's list (Agent SDK v0.3.259 or later). When the hook blocks the message at pickup and its output is a block alone, Claude Code drops the message. It never reaches Claude, isn't kept for a later turn, produces no result, and appears in no result's list.

Noor should set a timeout on waiting for any message sent mid-turn. The drop doesn't apply if the hook's output sets `continue: false`, in which case the message is stopped and does get a result.